An endpoint, parameter, or behavior that a Linked billing integration depends on today can be different later in the beta, and the service might not suit production workloads. The reason is the status of what Linked billing apps use: Claude Platform OAuth, which Anthropic classes as a Beta Service. It is offered as prerelease software under the Service Specific Terms together with the agreement the developer has with Anthropic, such as the Commercial Terms of Service.